**Is there anything in the Claude marketplace for bookkeeping? Someone mentioned "QuickStart", but that sounds like a setup guide.**

The name suggests a tutorial, but QuickStart is a plugin in the Claude marketplace, listed at claude.com/marketplace/plugins/quickstart. Its listing describes it in three words: "AI-powered accounting". The page has an "Add to Claude" button and names the tools that the plugin supplies, such as `create_record`, `list_records` and `run_report`. According to the listing, QuickStart brings a company's accounting, banking, subscriptions, SaaS metrics and reporting into Claude, and it is built for early-stage tech startups.